Three fields of an incoming `agent.custom_tool_use` event matter when a Claude Managed Agents (beta) client answers a permitted custom tool call: `name` and `input` go to your own function, which runs the tool and yields text, and `id` goes back to the server to identify the call. The reply event is `user.custom_tool_result`, shown here in the TypeScript SDK:

```typescript
const result = await callTool(event.name, event.input); // your function
await client.beta.sessions.events.send(session.id, {
  events: [{
    type: "user.custom_tool_result",
    custom_tool_use_id: event.id,
    content: [{ type: "text", text: result }],
  }],
});
```

Wrap the send so that a 400 refusal, possible after the calling thread is archived, is logged without stopping the loop.